**Checking payment authorization before analyzing behavior**

Before it analyzes an agent-initiated payment, the Claude Cookbook fraud review agent (Claude Managed Agents, MongoDB Atlas) is instructed to confirm that the user authorized it, by validating the signed AP2 (Agent Payments Protocol) Checkout and Payment Mandate JWTs. Any one of three outcomes calls for an immediate reject: `valid=false`, `constraints_satisfied=false` or `double_spend_detected=true`. The Python wrapper computes a pass from the same three values:

```python
ok = result["valid"] and result["constraints_satisfied"] and not result["double_spend_detected"]
```

The tool that runs this first step takes one required input, `transaction_id`, and is named `verify_mandates`.